Does a coding session leave an audit record if an Anthropic reviewer later views its prompts or responses? For Claude Code running with an API key, in an organization or workspace where Access Transparency is enabled, it does. The requests that Claude Code sends count as Claude API traffic, which is a covered surface. The view is reported on the Compliance API Activity Feed as an `anthropic_access` activity.